Before trying a risky upgrade to the libraries behind her data pipeline, Hana, an analyst at a regional bookstore chain, wants a way to mark the current state of her remote machine and come back to it if the upgrade goes badly. She is checking whether the tooling she uses with Claude has anything for that.

The Sprites plugin, listed in the Claude marketplace, lets Claude manage Sprites, which the listing describes as hardware-isolated, persistent Linux computers for running arbitrary code. Its MCP server provides four checkpoint tools:

```
checkpoint_create
checkpoint_get
checkpoint_list
checkpoint_restore
```

Going by the names, `checkpoint_create` is the one Hana would look to before the upgrade and `checkpoint_restore` the one for going back afterward. The other two, `checkpoint_list` and `checkpoint_get`, are named for listing checkpoints and retrieving one.